Marcus tracks token consumption for a small consultancy. When a colleague halts a memory-cleanup job partway, Marcus copies the token counts from the reply into his spreadsheet and marks the row as final. Later the numbers no longer match what he sees for that job.

The explanation lies in how the Claude API's Dreams API (research preview) handles cancellation. A dream is an asynchronous job that reads a memory store and past sessions, and `POST /v1/dreams/{dream_id}/cancel` stops it while it is `pending` or `running`. The dream's `usage` can keep changing after that response returns. The `input_tokens`, `output_tokens`, `cache_creation_input_tokens` and `cache_read_input_tokens` values in the cancel response may therefore not be final, and Marcus should record them as provisional figures.